**Annotated request: the message history of a stock-check agent on Claude Opus 5**

Below is the `messages` array, in raw JSON, that an agent sends to the Claude API after running a tool. Thinking, Claude's reasoning ahead of a response, is on.

```json
{
  "messages": [
    { "role": "user", "content": "How many desk lamps are in stock?" },
    {
      "role": "assistant",
      "content": [
        { "type": "thinking", "thinking": "", "signature": "EqMBCkYICxIM..." },
        {
          "type": "tool_use",
          "id": "toolu_01CswdEQBMshySk6Y9DFKrfq",
          "name": "get_stock",
          "input": { "item": "desk lamp" }
        }
      ]
    },
    {
      "role": "user",
      "content": [
        {
          "type": "tool_result",
          "tool_use_id": "toolu_01CswdEQBMshySk6Y9DFKrfq",
          "content": "14 units"
        }
      ]
    }
  ]
}
```

**The first block of the assistant message.** Its type is `thinking`, one of the two thinking block types that Claude can return. The other is `redacted_thinking`. Both go back to the API in the order received. Editing, reordering, or dropping some blocks of a run yields a 400 error.

**The `tool_result`.** It continues the assistant turn instead of starting a new one. It also matters for prompt caching, which stores the thinking block above together with this result.

**What can come next.** Claude may reason about the 14 units and then call another tool. On Claude Opus 5, reasoning between calls always arrives in thinking blocks. An agent of this kind can go further and preserve its reasoning across turns, ready for the user's next question.

**What the user sees.** An application can stream a summary of the thinking to the screen as it arrives and show the stock answer afterward. Display is a separate job from history: the stored assistant message must remain exactly as Claude returned it. The tool runner returns the blocks for a developer who prefers not to write this loop.